# Change Review: Two Proposals and Their Priority Tier Impact (Claude Opus 4.8)

Our organization holds an existing Priority Tier commitment for Claude Opus 4.8 on the Claude API. Priority Tier, a legacy service tier, puts requests ahead of other traffic. Its capacity is counted in input tokens per minute and output tokens per minute, and a request goes to standard tier when sufficient capacity is not there. "Burndown" below means how much of that capacity tokens consume. The two proposals touch different services and are assessed separately.

**Proposal A: lengthen the prompt cache lifetime (TTL) from 5 minutes to 1 hour.** The service caches a 2,000-token prefix and does not use US-only inference.

| Handling of the 2,000 tokens | Rate | Input burndown |
| --- | --- | --- |
| Ordinary input | 1 | 2,000 |
| Cache write, 5-minute TTL | 1.25 | 2,500 |
| Cache write, 1-hour TTL | 2.00 | 4,000 |
| Cache read | 0.1 | 200 |

Every write would consume 1,500 more tokens of input capacity. Output is unaffected and stays at 1 token per token.

**Proposal B: set `inference_geo: "us"` (US-only inference).** This service does not cache, and it handles 4,000 input tokens and 2,000 output tokens per minute. On Claude 4.6 and later models, a group that includes Claude Opus 4.8, US-only inference counts each input token and each output token as 1.1. The reason is that it is priced at 1.1x on those models and burndown follows relative pricing. Input burndown rises to 4,400 and output burndown to 2,200. This is the only case in which output departs from a 1-to-1 count.

**Reviewer note.** Both proposals raise burndown for some requests, so check the new totals against the committed per-minute amounts before approving.